**Tired of writing `async()` before every Claude call in Java?**

A codebase built around futures would have to insert `async()` into each request on the Anthropic Java SDK's default synchronous client. That repetition goes away if the client is asynchronous from the beginning. Most methods on such a client hand back a `CompletableFuture`, and the available options match those of the synchronous one. The type is `AnthropicClientAsync`, created through `AnthropicOkHttpClientAsync`:

```java
AnthropicClientAsync client = AnthropicOkHttpClientAsync.fromEnv();
CompletableFuture<Message> message = client.messages().create(params);
```

The variable `params` stands for a `MessageCreateParams` describing the request.